**Q: Steps for generating chunk summaries in the Claude Cookbook RAG guide? Where do they end up?**

The summary-generation stage of the Claude Cookbook retrieval augmented generation guide (July 2, 2024) has three steps:

1. Load the original document chunks.
2. Ask Claude for a 2-3 sentence summary of each chunk. The Python code uses `claude-haiku-5-5`.
3. Store both the original content and the summary of every chunk in a new JSON file, `data/anthropic_summary_indexed_docs.json`.

The work is done by `generate_summaries(input_file, output_file)`, called like this:

```python
generate_summaries('data/anthropic_docs.json', 'data/anthropic_summary_indexed_docs.json')
```

That call is commented out in the notebook, so uncomment it to regenerate the summaries. Because the output goes to a new file, the input file of original chunks is only read.